Three outcomes are possible when a Claude Messages API request reaches a workspace with inference restrictions. If the request names no geography, the workspace's fallback applies. If it names a permitted geography, that choice replaces the fallback. If it names a geography the workspace does not permit, the API returns a 400 error. The request field is `inference_geo`, the permitted list is `allowed_inference_geos`, and the fallback, which must itself be permitted, is `default_inference_geo`.